# Worked Example: From a Figma Frame to Code

Consider a developer who has added the Figma connector, also called the Figma MCP server, to Claude and who wants code for a settings screen designed in Figma. The steps below apply the capabilities described in the connector's Claude marketplace listing.

**Identify the design.** The developer selects the settings frame in Figma. Providing a node URL is the alternative route. Either action lets an AI agent turn that design into code.

**Bring in design context.** Layers in the design hold variables, components and layouts, and the server can pull all three out. This extraction exists so that the build adheres to the design's patterns.

**Reuse what the team already has.** Suppose the team's codebase includes a toggle component. The server informs AI agents about existing components, and it derives that knowledge from Code Connect information. The listing's claim is that output quality rises when a team's actual components are reused, so the developer's aim here is code that uses the existing toggle.

**Account for the screenshot limit.** The developer may want a visual reference for the frame and have the `get_screenshot` tool called. The listing warns that this tool is currently limited: when called in Claude and Claude Code, it returns a description of screenshots in Figma. The developer should therefore expect a description from that call in either product.